**Q: First time touching the Files API from .NET. Do I reach it through `client.Messages`, and what do I import for its types?**

The Files API has its own entry point in the Anthropic C# SDK, `client.Files`, so it isn't reached through `client.Messages`. Its types are in a dedicated namespace as well:

```csharp
using Anthropic.Models.Files;
```

As an example, a file produced as Agent Skills output is fetched with `client.Files.Download(fileId)`, and you then call `ReadAsStream()` on the response. The property and the namespace share a name, which makes the pair easy to remember: `client.Files` for making Claude Files API calls, and `Anthropic.Models.Files` for the Files API types.